Mei is planning a quarter's work for a research assistant whose users return to conversations days later and live on several continents. She wants to know how much of that the sample deployment already covers.

The pod-per-session Kubernetes tier for the Claude Agent SDK, in Anthropic's claude-cookbooks repository, lists three relevant things that it doesn't provide: durable session storage, gateway autoscaling and multi-region routing. The gateway is the service that creates agent pods and routes traffic to them.

Storage affects returning users directly. Transcripts go to `/data` on the pod's ephemeral filesystem, so once an idle pod is reaped, the next message on that `session_id` gets a fresh pod with no history. The README offers two fixes. One mounts a PersistentVolumeClaim at `/data`, which couples each session to a volume in one zone. The other mirrors `/data` with the SDK's `SessionStore`, which needs a hook that `server.py` doesn't yet have.